The wording “Couldn’t verify access” covers two separate situations in Claude Platform's Verification Portal. During linking of an AWS account, Google Cloud project or Azure subscription, your cloud may not have finished applying the setup, so give it a minute and click **Try again**. After a refresh of an account that is already linked, the fix is to grant the access again. That account remains linked while you do so.